**Worked example: an invoice-extraction script on `anthropic` Python SDK 1.x**

A script sends PDF invoices to Claude through the beta Messages API, asks for a JSON result shaped by a Pydantic class named `Invoice`, and also makes one low-level request with raw bytes. Three lines from its 0.x version need edits (`...` marks arguments that stay unchanged):

```python
from anthropic.types.beta import BetaBase64PDFBlockParam

client.beta.messages.create(..., output_format={"type": "json_schema", "schema": Invoice.model_json_schema()})
client.post("/v1/example", body=b"raw payload", cast_to=httpx.Response)
```

**The import.** `BetaBase64PDFBlockParam` was removed in 1.x. Its replacement, `BetaRequestDocumentBlockParam`, lives in the same `anthropic.types.beta` module and is the same type, so the edit is a rename of the import and of each annotation that mentions it.

**The schema.** `beta.messages.create()` has lost its `output_format` parameter. One repair wraps the dict as `output_config={"format": {"type": "json_schema", "schema": Invoice.model_json_schema()}}`. Because the schema comes straight from a class, the script takes the route that is usually better and calls `beta.messages.parse()` with `output_format=Invoice`.

**The raw request.** On the client's `get`, `post`, `put`, `patch` and `delete` methods, 1.x JSON-serialises whatever is given as `body=`, and raw `bytes` no longer work there. They go through `content=`, as would an iterator feeding a streaming upload. The response type changes to `httpx2.Response`, since the SDK now uses `httpx2`, the maintained fork of `httpx`.

```python
from anthropic.types.beta import BetaRequestDocumentBlockParam

client.beta.messages.parse(..., output_format=Invoice)
client.post("/v1/example", content=b"raw payload", cast_to=httpx2.Response)
```